**Checking why a user's requests are refused**

When a Claude for Government user's requests start being refused, they may have reached one of the two per-user spend limits that every seat tier defines, one covering 5 hours and the other 7 days. Hitting just one is enough, and the refusals last until that limit resets. An owner can see how much of both is consumed, and hover to learn the reset times, using the **Usage** bars on that person's card on the **Users** page.